Haruto changed the Redis example adapter in his checkout of the Claude Agent SDK for Python. He wants a quick check with no server running, then a stricter check against the real thing before he opens a pull request.

The reference Redis `SessionStore` adapter, unpackaged example code that mirrors session transcripts to Redis, has a test module for each need. The unit tests mock Redis in-process with `fakeredis` and need the optional `[examples]` group:

```bash
pip install -e '.[dev,examples]'
pytest tests/test_example_redis_session_store.py -v
```

The live module talks to a real Redis server and is skipped unless `SESSION_STORE_REDIS_URL` is set:

```bash
docker run -d -p 6379:6379 redis:7-alpine
SESSION_STORE_REDIS_URL=redis://localhost:6379/0 \
    pytest tests/test_example_redis_session_store_live.py -v
```

Each live run writes under a random `test-{hex}` prefix and removes those keys with `SCAN` and `DEL` on teardown.